Sending just the newest messages makes sense only while the Claude Messages API has an earlier response to attach them to. Code that manages a message thread (beta `message-threads-2026-08-12`) by hand checks two conditions first: threading hasn't been abandoned for this conversation, and a response id was saved from a prior turn. The very first turn fails the second test and sends everything. A turn that passes omits `system` and `tools`, either of which would cause a 400, and sets this `thread` value, which makes it a continue request. In Python:

```python
if threaded and previous_id is not None:
    thread = {"type": "continue", "previous_message_id": previous_id}
```